**Q: I mentioned @Claude in a DM I've had going with a teammate for months, and Slack said "Agents can only be added at the start of direct messages." Which setting should I ask our Claude admin to flip?**

There isn't one. That notice comes from Slack, and the rule is Slack's rather than a Claude Tag setting, so your Claude admin can't change it. Slack adds an agent such as Claude to a DM only when the DM is created. In a DM that already exists, your mention never reaches Claude, which is why it doesn't reply. You can move the conversation to a private channel that includes Claude, which Slack's notice offers to do, or message Claude one-to-one.